Silence during a repository scan, then a burst of traffic once someone started fixing a finding: that pattern puzzles the developer who monitors the prompt-checking endpoint at an online grocery service.

The endpoint is an AI security server for Inference hooks, which give a Claude Enterprise organization an allow or deny verdict on governed requests before inference. The pattern is expected. Claude Security scans (beta) are hosted scans that Anthropic runs on connected repositories. Their model calls aren't governed and never reach the endpoint, and the organization sees their results but not their transcripts.

Two related activities are governed. One is a session that a user opens to fix a finding. The other is the Claude Security plugin in Claude Code. His alerting should expect requests from those two and none from the hosted scan.